**Questions and answers on Claude Managed Agents session event types**

These answers concern types defined in the beta Claude Managed Agents session Events API.

**Which type says how a workflow run ended?**
`BetaManagedAgentsWorkflowRunResult` does, with Completed, Error and Stopped variants. The phases that a run's plan declares are a separate matter, each represented by `BetaManagedAgentsWorkflowRunPhase`.

**Where is the reason that a workflow run failed to finish?**
It is in `BetaManagedAgentsWorkflowRunErrorObject`, which also covers runs that were not created. Its members include `BetaManagedAgentsTimeoutWorkflowRunErrorObject`, `BetaManagedAgentsProgramWorkflowRunErrorObject` and `BetaManagedAgentsUnknownWorkflowRunErrorObject`. More types may be added, so on `workflow_run.status_ended` a client facing an unrecognized `type` should rely on the event's `result.type`.

**Is there a structured description of a refusal?**
Yes. `BetaManagedAgentsSessionRefusalStopDetails` holds structured information about a refusal.

**Which type reports tokens for one model request?**
That is `BetaManagedAgentsSpanModelUsage`.

**What does `list_cost` represent?**
It is an optional field of `BetaManagedAgentsSessionUsageSnapshot`, the point-in-time record of a session's cumulative usage. The field is a `BetaMonetaryAmount` that gives the cumulative list cost of the session across all turns at public list rates. The same snapshot's `server_tool_use` field, a `BetaManagedAgentsServerToolUsage`, gives cumulative usage of server-executed tools across all turns.

**How is a search result described?**
`BetaManagedAgentsSearchResultCitations` holds its citation settings in a boolean named `enabled`. `BetaManagedAgentsSearchResultContent` holds its text content, using `type: "text"` and a `text` string of at least one character.